Once a Claude Code plugin eval suite finishes, its report is saved locally at a path like `evals/results/<timestamp>/report.html`, printed after `Report:`. Accounts that are able to publish reports also get a claude.ai URL after `Published:`; other accounts see no such line and open the local file. To skip publishing and have only the local copy, add the `--no-publish` flag to `claude plugin eval`.

```bash
claude plugin eval . --no-publish
```